**Sign-in with Claude failed, and it wasn't `access_denied`**

*Connector sign-up flow. Our sign-in request to `auth.claude.com` failed with something other than `access_denied`. Retry or bail?*

Offer a retry first. For sign-up with Claude from a connector, which is in beta, keep the authorization request that Claude sent to your server and give the person the option to try again. If the sign-in still fails after that, report it: redirect to the `redirect_uri` from Claude's request, using Claude's `state` and `error=server_error`. An `access_denied` result from your sign-in request is handled differently. For that one, you show your login page with a cancel option and return `error=access_denied` if the person cancels.